When Anthropic limits service to an end user until an action is resolved, possibly still serving them in part, the Claude API user profile (beta) shows an open enforcement action. If the end user can clear it right away by passing an identity check, the entry's `action` is `verify`. If no step is available to them at present, `action` is `null`, which also covers the period when a submitted check is under Anthropic's review. The `enac_...` ID does not change while the action remains open. This kind of entry has `type: "restriction"`.